**`ultrathink` and skill `effort` after a fallback**

`ultrathink` raises the effort of a single Claude Code turn, and a skill's `effort` frontmatter can also set a turn's level. If safety classifiers flag such a turn and Claude Code switches the session to a fallback model, that level applies to that turn. Later turns run at the level that the effort resolution order gives the fallback model.